**Custom-styled QR codes from Claude**

Claude can generate a QR code that links to a website and style it to suit a brand. One example is a code drawn with rounded corners instead of blocky squares, which gives it a more organic appearance. Claude can place the code on a business card and also deliver it as a separate high-resolution PNG file.